`slack_search_public` is the tool that the Slack plugin's `standup` command, in anthropics/knowledge-work-plugins, has Claude use to find the user's recent messages. Two filters narrow the search:

```
from:<@USER_ID>
after:
```

In the first, `USER_ID` stands for the current user's ID. The second is set to yesterday's date. According to the command, this search captures messages from the last working day.